**The `agent-runtime` branch**

`agent-runtime` is the GitHub branch to which the coding agent git-pushes its work in the archived anthropics/riv2025-long-horizon-coding-agent-demo repository. A push to it triggers two GitHub Actions workflows. `deploy-preview.yml` deploys to S3 and CloudFront, which yields a preview URL for the generated app. `deploy-infrastructure.yml` runs a CDK deploy and writes `deploy-state` to SSM, the AWS parameter store that the project uses for state coordination.